Every Claude model answers with a 400 when a request sets thinking to `"disabled"` and also includes the preserved-thinking control. A model without preserved thinking is otherwise tolerant: the control has no effect there, but the response still reports blocks dropped by the model check, which determines whether that model can read a given thinking block. The control in both cases is `thinking.block_binding`, sent under the `thinking-binding-controls-2026-08-01` beta header.